When its main model is down, a retail support bot reroutes to a backup and adds "running in backup mode" to its system prompt, where the line then stays. Soon the conversation shows a `system_rerendered` break, and the developer blames the model change.

Under preserved thinking on the Claude API, a prefix check verifies that the conversation before a replayed `thinking` block is unchanged. The request's `model` field is outside that record, so a switch alone never fails the check. The failure comes from something re-rendered on the switch that persists afterward, such as a fallback banner or a prompt keyed to whichever model answered last. A prompt change appears as `system_rerendered`, and tool changes appear as `tool_set_changed` or `tool_schema_changed`.

The developer should look for prompts or tool lists that vary with the route, and send the same `system` and `tools` wherever one model checks another's blocks.